A nonprofit is opening a second office, and its systems administrator, Yusuf, wants to add the new office's address range to the approved list for the Claude organization. His first draft of the request contains only the new range.

Sending that draft would drop the first office. The Claude API's Replace IP Allowlist endpoint, part of the beta Organization endpoints, does not append:

```
POST /v1/organizations/ip_allowlist
```

It swaps the organization's IP allowlist for a new list in one atomic write, and any range absent from the request is removed. Yusuf therefore has to send the complete list, old ranges and new together. He can read the current list beforehand with `GET /v1/organizations/ip_allowlist`.

Replacing the list has no effect on enforcement. The call doesn't turn enforcement on or off, so whichever state was in place before his request remains afterward.